`variant.JSON.Input.Raw()` yields a tool call's input as a raw JSON string in the Anthropic Go SDK, ready for `json.Unmarshal`. The `variant` comes from type-switching on a `ContentBlockUnion` with `block.AsAny().(type)`. A manual tool loop, one you write yourself around `client.Messages.New`, first compares `resp.StopReason` with `anthropic.StopReasonToolUse` and ends on a mismatch, after handling a paused turn separately.

```go
if resp.StopReason != anthropic.StopReasonToolUse {
    break
}
for _, block := range resp.Content {
    switch variant := block.AsAny().(type) {
    case anthropic.ToolUseBlock:
        var in struct {
            A int `json:"a"`
            B int `json:"b"`
        }
        if err := json.Unmarshal([]byte(variant.JSON.Input.Raw()), &in); err != nil {
            log.Fatal(err)
        }
    }
}
```